**Sending a first message to Claude from Rust**

To greet Claude Opus 5.6 from a Rust program and print its reply, wrap the greeting in `MessageParam::user`, select `Model::ClaudeOpus5_6`, and set `max_tokens` to 1024. An async `main` marked `#[tokio::main]` and returning `anthropic::Result<()>` lets `?` pass errors up. With the beta `anthropic` crate, a `MessageCreateParams` builder collects these values, and the Messages API call that takes them is `client.messages().create`.

```rust
use anthropic::{
    Client,
    types::messages::{MessageCreateParams, MessageParam, Model},
};

#[tokio::main]
async fn main() -> anthropic::Result<()> {
    let client = Client::from_env()?;
    let params = MessageCreateParams::builder()
        .model(Model::ClaudeOpus5_6)
        .max_tokens(1024)
        .messages([MessageParam::user("Hello, Claude")])
        .build();
    let message = client.messages().create(params).await?;
    println!("{}", message.text());
    Ok(())
}
```